**No accuracy guarantee and no nf-core endorsement**

Neither an official endorsement from the nf-core community nor an affiliation with it stands behind this integration of nf-core pipelines into Claude Code, and the accuracy of its bioinformatics outputs is not guaranteed by Anthropic. Anyone using the outputs is advised to apply standard practices for validating computational analyses. The nextflow-development skill, in the bio-research plugin of Anthropic's knowledge-work-plugins repository, states all of this in its disclaimer.